The top-level field `evaluated_at`, returned by the Compliance API at `GET /v1/compliance/organizations/{organization_id}/security_posture`, holds the time of the call itself, which is when the endpoint evaluated every control. A value looks like this:

```json
"evaluated_at": "2027-02-09T09:00:02.417305Z"
```

The field says when the evaluation ran. It does not promise that the Security posture results include every edit made up to that instant, because a change from the preceding few minutes might not show.